**Decision guide: does Plus AI MCP fit your presentation work?**

Plus AI MCP is a Claude marketplace plugin that brings Plus AI's PowerPoint creation and editing into Claude. The questions below help determine whether it matches a given need.

**Which file formats do you need?** The plugin creates native PowerPoint presentations in PPTX format and exports both editable PowerPoint files and PDF files. Its inputs include documents, notes and source material, which it turns into decks.

**Do you have the right account?** Getting started means connecting a Plus AI account. Creation and editing are limited to accounts with eligible access, and they spend your Plus AI credits.

**Is your work mostly revision?** Existing presentations are within scope. The plugin edits the content and layouts of their slides, and it generates charts, tables, diagrams and icons.

**Do the tools cover your workflow?** There are seven:

- `continue_presentation_agent_session`
- `create_presentation`
- `create_presentation_with_agent`
- `get_presentation_agent_session`
- `list_files`
- `open_presentation`
- `upload_file`

**How should you read the rating?** The plugin's marketplace listing calls it the "Highest-rated MCP for professional presentation makers." That description is the listing's own claim and should be weighed as such.

A user who wants PPTX or PDF output, holds an eligible Plus AI account and has credits to spend meets the plugin's stated conditions for creating and editing presentations.